**Grouping usage and cost by Project in the Java SDK**

Breaking down the usage and cost reports by claude.ai Project or by Project tag became available to Anthropic Java SDK users on 2026-12-10, with both filtering and grouping supported for each. The Admin API gained Project tag support that day too, and beta telemetry destinations received a `traces` field under `delivery_health`, written `delivery_health.traces`. The release responsible was anthropic-sdk-java 3.20.0.